Operators cannot be expected to know how every configuration option behaves against every other one. From that premise follows a division of blame: a lone bad setting is the operator's mistake, but a pair of individually sensible settings that jointly and silently switches off enforcement is a defect in the product. This reasoning is the rationale that the Claude Security plugin for Claude Code gives for its Configuration Interaction Audit, the third stage of the attack-surface-analysis pipeline.